Tomasz, who builds internal tools at a publishing house, has a plugin for guided feature work and is unsure how to start it. He also wonders whether he must have his request fully worded first.

The Feature Development Plugin from Anthropic's `claude-plugins-official` repository is launched with one command, `/feature-dev`, and it accepts two forms. The first passes a description of the feature:

```bash
/feature-dev Add user authentication with OAuth
```

The second is the command with nothing after it:

```bash
/feature-dev
```

Either form is valid, so Tomasz can begin without a finished description. The command launches a guided feature development workflow with 7 distinct phases and leads him through the entire process interactively. The first phase, Discovery, clarifies the feature request if it is unclear.